Wei manages money for a family office and wants to estimate what a company's shares are worth from the cash the business is expected to generate. Gathering the financial figures and setting up the projections is the slow part for him.

The method he has in mind is a DCF, or Discounted Cash Flow, model. The Model Builder plugin in the Claude marketplace includes a skill named `dcf-model` that creates DCF models for equity valuation. It covers both of Wei's slow steps. For inputs, `dcf-model` retrieves financial data from SEC filings and analyst reports. For the model itself, it builds cash flow projections along with a calculation of WACC, the weighted average cost of capital. Wei adds Model Builder to Claude and asks for a DCF valuation of the company.